**Don't treat the returned `403` code as the full diagnosis**

A customer isn't linked, and the request meant to bill them also uses the wrong credential. Which error will the Claude API return? In linked billing (Claude Platform OAuth, beta), it can be either of two `403` codes, since the request meets causes of both. Troubleshooting that stalls on one list of causes should move on to the other list, and code should handle the pair together. The pair is `user_profile_billing_not_authorized` and `user_profile_not_billable`.